**The Video SDK Web Preflight Runbook in the Zoom Plugin**

Anthropic's knowledge-work-plugins repository on GitHub has a partner-built folder, and one of the plugins in it is the Zoom plugin, a Claude plugin for planning, building and debugging Zoom integrations. Its video-sdk skill contains a checklist titled "Video SDK Web 5-Minute Preflight Runbook", stored at `skills/video-sdk/web/RUNBOOK.md`. The runbook is meant to be used before deep debugging begins.

The document is explicit about its own status. The skill's entrypoint is `SKILL.md`, and the runbook calls itself a recommended operational convention rather than a required skill file. It also cautions that SDK and API names can drift from one version to another, so current names should be validated against the docs before release.

The checklist opens with the integration surface, meaning which Zoom product the app is built on. The developer confirms that the app is a Video SDK custom session flow for Web and not the Meeting SDK, and that its UI and state are driven by session events rather than meeting semantics. Wrapper platforms carry a further requirement: JS/native bridge synchronization checks.

Credentials come second. The SDK Key and Secret of the Video SDK app are stored server-side, the backend generates the session JWT token (a JSON Web Token), and the session fields, `sessionName`, `userName` and role type, are resolved before the app joins.

For custom flows, the runbook refers the reader to another file. Transfers from a waiting room to the main session, along with browser and CSP (Content Security Policy) edge cases, are covered in `troubleshooting/common-issues.md`, in the part headed "Real-World Integration Pitfalls (Custom Waiting Room Flows)".